`shopping-analyst` is a shopping feeds analyst for Windsor.ai that is included in the Windsor.ai for Shopping Feeds plugin for Claude. It is meant for multi-step work. The platforms it works across are Google Merchant Center, Google Ads, Meta Ads, Microsoft Ads (Bing Ads), Google Analytics 4, Google Search Console, Shopify and WooCommerce.